**Q: Should I use `AnthropicBedrock` to call Claude Platform on AWS? It's the only AWS client I know.**

No. Claude Platform on AWS has its own SDK client, `AnthropicAWS`, which is in beta. Its name varies by language:

| Language | Client |
| --- | --- |
| TypeScript | `AnthropicAws` |
| C# | `AnthropicAwsClient` |
| Go | `anthropicaws.NewClient()` |
| Java | `AwsBackend` |
| PHP | `Anthropic\Aws\Client` |
| Ruby | `Anthropic::AWSClient` |
| Rust | `aws::Client` |

`AnthropicBedrock`, or the Bedrock SDK, is for Amazon Bedrock's `bedrock-runtime` endpoint. Bedrock's other endpoint, `bedrock-mantle`, uses `AnthropicBedrockMantle`. Capitalization is easy to get wrong: TypeScript uses `AnthropicAws`, while Ruby uses `Anthropic::AWSClient`.